You don't type either project name by hand when you move a Claude Enterprise MCP tunnel to a second Docker Compose project without a gap. The name of the project already serving comes from the Compose config, and the replacement's name is generated with the prefix `mcp-tunnel-`:

```bash
OLD=$(docker compose config | sed -n 's/^name: //p')
NEW=mcp-tunnel-$(date +%s)
```

Run this in the install's deployment directory and keep that shell for the remaining steps. The two shell variables, `OLD` and `NEW`, last until the final chained command of the procedure removes them with `unset OLD NEW`.